**Stopping an MCP task versus exiting Claude Code**

Stopping a task and leaving Claude Code look different to a Model Context Protocol (MCP) server. If the person or Claude stops a long-running task while the server is connected, the server receives a cancellation request. If the person exits Claude Code instead, no such request arrives, so a server author can't count on one as a signal that the session ended. The request in question is `tasks/cancel`.